Residents post ideas to a town's online suggestion box, and a weekly Python job screens them through the Claude API. When the developer moved from one suggestion per call to many per call, `max_tokens=200` stayed in the code. In a week with many flagged posts, the JSON reply was incomplete and parsing failed.

With batch moderation, where one prompt carries several messages, the reply lists an `id`, categories and an explanation for every violation. The `max_tokens` parameter might therefore need to be increased to accommodate longer responses. Anthropic's batch example uses 2048:

```python
response = client.messages.create(
    model="claude-haiku-4-5-20251001",
    max_tokens=2048,
    messages=[{"role": "user", "content": assessment_prompt}],
)
```

`assessment_prompt` holds the suggestions, unsafe categories and output format. Each model has a maximum number of tokens it can output, so the developer should check that figure for the chosen model before raising the value.